**Going through timesheet problems one by one**

A café owner, Lucia, has six timesheet problems marked on this week's pay run and ten minutes before the lunch rush. She would prefer to glance at the list and approve it all at once.

With the payroll-prep skill from Anthropic's small-business plugin, Claude walks her through the flags individually. A flag is a marked anomaly, such as overlapping entries or an unexpected rate change. For each one, Claude covers what was found, what it would mean if left as is, and what the owner wants done. It then records the answer and applies it.

The skill forbids batching flags into a single "looks good?" question, and its reason is short: "Each one is a person's pay." Lucia makes six separate decisions, one for each flag on the run.